In Claude Code, skills can arrive from MCP servers, and an organization can block them depending on where the server came from. Skills from claude.ai connectors stay available, whereas skills from a server that a user, a project, or `--mcp-config` added are blocked. That split takes effect when an administrator puts `"skills"` in the `strictPluginOnlyCustomization` array, a key that is set only in managed settings.